Claude Fable 5.2, Claude Opus 5.6, and Claude Sonnet 5.6 match Claude Haiku 5.5 on size limits, with a 1M token context window and 128K max output on the synchronous Messages API. All four use adaptive thinking, where the model decides how much to think, and it is always on for the first three. The effort parameter that steers it defaults on the Claude API to `high` for Claude Fable 5.2 and `medium` for the other three models.